Priya maintains an internal assistant for a freight company, built on the Claude Messages API with `claude-sonnet-5`. Her loop runs without errors, yet the assistant looks up a shipment three times to answer one question, and it sometimes sends `8841` where her code expects a full tracking code. She spends an afternoon refactoring the function that queries the shipment database.

That refactor can't reach the problem. In tool use with the Messages API, Claude never receives the function that runs a tool. It sees two things: the tool definition Priya sends, a block of JSON describing the tool, and the results her code returns. When Claude calls the wrong tool, makes several calls for one fact, or passes a badly formatted value, the definition is the first place to look. Priya should open that JSON and read it as Claude would, without her function beside it.